**I heard a marketplace can install a Claude Code plugin by running a command on a developer's machine. Can we forbid that company-wide?**

Yes. That mechanism is the `command` plugin source, which installs a plugin by running a marketplace-declared command on the user's machine. Block it with `disableCommandPluginSources`, a managed-only Boolean that requires Claude Code v2.1.229 or later:

```json
{
  "disableCommandPluginSources": true
}
```

With `true`, Claude Code doesn't run the marketplace-declared command and doesn't install or update command-sourced plugins. It also stops loading the ones already installed in terminal sessions. Setting `false` explicitly allows command-sourced plugins. Leaving the key unset makes Claude Code follow the `allowManagedHooksOnly` setting.